Error responses from the six Access Transparency transparency log endpoints (beta) all use the standard Compliance API JSON envelope, even on endpoints that serve text or binary. `400` covers, among other causes, an unknown query parameter, an invalid value for one of the endpoint's own parameters, and a key covering a whole parent organization when the Compliance API is enabled for your organization but not for that parent. `429` signals the Compliance API rate limit, shared per parent organization, so honor `retry-after`. `503` means the log is temporarily unavailable, so retry with backoff.